**Plugin code that runs unsandboxed in Claude Code**

A plugin's hooks and monitors (shell commands), its MCP and LSP servers, and any processes started by its mod (JavaScript running inside Claude Code) all execute outside the sandbox. What they have in common is that the plugin runs this code by itself, rather than Claude invoking it as a tool call. Permission rules and the sandbox in Claude Code are scoped to Claude's tool calls, so this plugin-run code is beyond their coverage.